**Claude Desktop's fallback on a Windows device without SSH tools**

Git for Windows places an `ssh-keygen.exe` in `Program Files\Git\usr\bin`, and Claude Desktop uses that copy, when it exists, starting with version 6.6395.0. The fallback applies to devices that lack three things: a configured `sshClientPath`, an OpenSSH client the app can use, and `ssh-keygen.exe` on the user's `PATH`. Such a device connects through the built-in SSH client, and the value of `sshTransport` doesn't change that.